After bumping the `Anthropic` package to 13.0.0, the first C# version to use Claude API version `2026-10-21`, the author of a quest-dialogue editor for a video game studio sees a compiler error on the property that held beta names for a model listing. The class name looks right, which makes the error puzzling.

Two namespaces contain classes with identical names. `ModelRetrieveParams` and `ModelListParams` in `Anthropic.Models.Models` belong to the non-beta methods and have no `Betas` property anymore. The methods on `client.Beta.Models` take the same-named classes in `Anthropic.Models.Beta.Models`. The fix changes the `using` line and the call:

```csharp
// Before
using Anthropic.Models.Models;

var page = await client.Models.List(new ModelListParams { Betas = [beta] });

// After
using Anthropic.Models.Beta.Models;

var page = await client.Beta.Models.List(new ModelListParams { Betas = [beta] });
```

These beta methods return `BetaModelInfo` instead of `ModelInfo`.